On the same afternoon, a second-year student in an immigration clinic prepares a plain-language letter for his client and a progress memo for his supervising professor. The letter gets marked for review and the memo does not, and he wonders whether something went wrong.

Both results match the supervision routing of the `status` skill in Anthropic's legal-clinic plugin, part of the claude-for-legal repository. A client-facing update, produced with `/legal-clinic:status client`, is usually a flag trigger, meaning that it is marked for a supervisor's attention, because it is client communication. An internal status, produced with `/legal-clinic:status internal`, gets no flag, since it is going to the professor anyway.

The rule for client updates says "usually", not always. Routing follows the clinic's settings in `~/.claude/plugins/config/claude-for-legal/legal-clinic/CLAUDE.md`, so the student can check that file for his clinic's supervision style.